**Q: I'm brand new to this. What do I need to install to call Claude from a Python script?**

You need one package, `anthropic`, which is Anthropic's Python SDK for the Claude API. Install it with pip:

```bash
pip install anthropic
```

The import name matches the package name, so your script starts with `import anthropic`. From there you create a client, the object through which your requests to the Claude API go:

```python
import anthropic

client = anthropic.Anthropic()
```

With no arguments, that constructor looks up your credentials from the environment, for example from the `ANTHROPIC_API_KEY` variable.